Claude API support for adaptive thinking, Claude's per-request decision on whether and how long to reason, spans 18 models in both the Messages API and Managed Agents. The Opus entries are Claude Opus 4.6, 4.7, 4.8, 5, 5.5 and 5.6. The Sonnet entries are Claude Sonnet 4.6, 5, 5.5 and 5.6. Claude Fable 5, 5.1 and 5.2 are included, as are Claude Mythos 5, 5.1, 5.2 and Claude Mythos Preview. Claude Haiku 5.5 completes the list.